How long should an MCP tunnel's server certificate remain valid? On Claude Platform, where MCP tunnels are in research preview, the setup component answers 90 days unless told otherwise, and that holds for the certificate made by `setup init` as well as for a replacement made by `setup renew-cert`. The default is expressed in hours as `2160h`. A different period is requested through `--cert-duration`, which both subcommands accept.

```bash
setup renew-cert --output dir:/path --cert-duration 1440h   # 60 days
```